**A naming difference when translating thread code from PHP to Ruby**

A line-by-line translation of threaded Claude code from PHP into Ruby goes wrong at one spot. Creating the helper for message threads (beta, Messages API) looks alike: `$client->beta->messages->thread(...)` in PHP becomes `client.beta.messages.thread(...)` in Ruby. Sending a turn does not carry its name over. Where PHP writes `$thread->send([...])` with an array, Ruby passes a hash to a method named `send_message`, as in `thread.send_message({...})`. The helper needs PHP SDK 1.2.0 or Ruby SDK 2.2.0 at minimum.